**When not to send a customer's browser to the Claude approval page**

The redirect that takes a customer to approve your OAuth app shouldn't be unconditional. In Linked billing, the beta Claude Platform feature that lets a customer's Claude organization pay for your app's Claude API requests, there's a case in which the browser stays where it is. Check the outcome of the pushed authorization request before redirecting, and skip the redirect when that request has failed.